Yuki, a site reliability engineer, types absolute paths into Claude Code all day. She has learned that a slash after a space can bring up command suggestions in the middle of a prompt, and she expects every path to leave a popup hanging over her text. She considers wrapping all paths in quotes to avoid it.

The workaround isn't needed. Claude Code's mid-prompt command completion, which begins when `/` follows a space, matches only commands whose names start with the letters typed after the slash. In a prompt such as `summarize /tmp/notes.md`, the path doesn't keep a list open. In `run the tests, then /com`, by contrast, Claude Code offers commands whose names begin with `com`. Yuki can write paths as she always has and still get command names completed when she wants them.